`tool_result` is the block that returns a tool's output in a Messages API request, and it closes a three-message sequence. The question comes first, then the assistant's `tool_use` call with any thinking blocks from that response, then the result under the same ID. In Python:

```python
messages=[
    {"role": "user",
     "content": "Will product MUG-7 sell out before a reorder lands?"},
    {"role": "assistant", "content": [
        {"type": "tool_use", "id": tool_use_id,
         "name": "get_record", "input": {"id": "MUG-7"}}]},
    {"role": "user", "content": [
        {"type": "tool_result", "tool_use_id": tool_use_id,
         "content": "..."}]},
]
```

With interleaved thinking (reasoning between tool calls), Claude Opus 5.6 can think about that result first.